/loop is Presien's agentic intelligence platform for construction and mining sites. It reasons over live worksite data around the clock and surfaces risks before they become incidents. Presien extended /loop by connecting its data infrastructure to Claude on the Claude Platform through MCP, the link by which Claude reaches Presien's data and tools. Anthropic's case study reports that the MCP server integration was built in weeks on top of infrastructure Presien already had.